**Design note: when Access Transparency data arrives and how long it lasts**

An organization enrolled in Access Transparency sees its events in two places in the Compliance API: the Activity Feed and the transparency log (beta), a signed, append-only record used to detect tampering. A verification job has to account for the timing and retention of both.

**Arrival.** An event reaches the Activity Feed within 2 business days of the access it describes. It joins the log only when it is eligible to be served, which means that the log cannot disclose an event ahead of time. The log is written first, however, so a job comparing the two may briefly find an entry in the log with no matching event on the feed. The job should not count that gap as a discrepancy.

**Feed retention.** Access Transparency events on the feed follow the feed's rule, under which activities are retained for 6 years.

**Log retention.** The log has no expiry, and Anthropic removes nothing from it, since removal is exactly the change that the log exists to detect. It is kept when the organization stops using Access Transparency and after the organization is deleted. Entry bundles, which carry each event's leaf fields, keep those fields as long as the log exists. A disenrolled organization reads the log at the same endpoints, and enabling Access Transparency again resumes that log. Customers cannot delete or edit entries, because the endpoints only allow reads.

**State the job keeps.** The job stores the last checkpoint it verified (the log's signed commitment to all entries so far) in durable storage. That record extends a one-day consistency result across the whole period of observation. Run the job daily or more often, with hourly as a reasonable choice.